**What Claude may not copy or name in a math check**

Retrieved problem text, contexts and teacher notes are not to be repeated word for word when Claude writes a math check under these instructions, and the curriculum, publisher or research source behind them is not to be named. The wording is: "never reproduce retrieved problem text, contexts, or teacher notes verbatim, and never name the curriculum, publisher, or research source." This is the copyright rule of the `k12-check-for-understanding` skill, found in `references/math.md` in Anthropic's `k12-teacher-skills` GitHub repository.